Claude Opus 5.6 and Claude Sonnet 5.6 support computer use on Claude Models on Google Cloud (Anthropic managed) through the tool version `computer_toolset_20260801`. Both models reject the version `computer_20251124` on this platform, so a request to either one should name the toolset. Computer use as a feature is supported here, but the complete list of tool versions the platform accepts is unconfirmed, so any other version deserves a test before an application depends on it.